Three pieces of a bakery production assistant on Claude Sonnet 5.5 refresh on every turn: the oven temperature in the system prompt, an orders-remaining note at the end of the history, and a pinned production sheet. All three are rewritten in place.

Each rewrite breaks preserved thinking, the check that a replayed `thinking` block still matches the system prompt, tools and messages before it. The remedies differ:

- **Oven temperature (Tier 1, accidental).** A date, counter or live state re-rendered into the system prompt is an edit to remove.
- **Orders-remaining note (Tier 2, fixable).** Append tail state as new turns rather than rewriting it.
- **Pinned sheet (Tier 3, recurring).** A pinned document rewritten every turn keeps costing on each conversation that reaches it, so measure the drops and decide.

The first two are one-time fixes.